# "Delete what Claude has learned about my writing"

"Delete what Claude has learned about my writing" is an option under Writing style in the Settings of Claude for Outlook. Selecting it removes three things: the style guide, which Claude writes from recent sent mail so drafts match the user's sentence length and formality; Claude's scratchpad; and what Claude learned from the user's edits on that device. Claude for Outlook is an add-in that is generally available on Pro, Max, Team, and Enterprise plans and through third-party platforms, and it is not part of the Free plan.